On his first day with a marketing analytics team, a new hire finds a Claude Managed Agents deployment with a vague name and wonders what its agent is actually supposed to deliver. The answer is in the Anthropic Terraform provider's `anthropic_beta_deployments` data source, at `items.initial_events.user_define_outcome.description`. This read-only string states what the agent should produce; it is the task specification.

It travels in the `user_define_outcome` event, part of `initial_events`, the list of events sent to each session immediately after creation. He should not confuse it with `items.description`, a separate string at the top level of each item that describes what the deployment does. The nested `description` is the specification of the task itself, and it sits next to `max_iterations` and `rubric`, which says how to grade the outcome.